**Q: I was under the impression that the `anthropic-version` header is mandatory. A teammate's script removes organization members through the Claude API without listing it. Is that script wrong?**

Your teammate's script is fine on that point. For the Claude API's Remove User endpoint, `DELETE /v1/organizations/users/{user_id}`, the `anthropic-version` header is defined as an optional string, so the endpoint does not list it as a requirement.

You can still include it. A call that sends the header looks like this:

```bash
curl https://api.anthropic.com/v1/organizations/users/$USER_ID \
    -X DELETE \
    -H 'anthropic-version: 2026-10-21' \
    -H "Authorization: Bearer $ANTHROPIC_API_KEY"
```

Here `2026-10-21` is the string value given to `anthropic-version`.